An agent that controls a desktop through Claude's computer use tool may also need the bash tool, the text editor tool or a tool its developer defined. Each of these can be offered in the same request as computer use. To do so, list them together with the `computer_toolset_20260801` entry in one `tools` array, which holds custom tool definitions just as it holds the bash and text editor tools.